**Q: I inherited a service with API keys, profiles and federation variables all over the place. How does the Anthropic SDK decide which credential to use?**

It checks five sources in a fixed order and uses the first one that yields a credential:

1. A constructor argument (an API key, access token, or credentials) overrides everything else.
2. `ANTHROPIC_API_KEY` or `ANTHROPIC_AUTH_TOKEN` comes next.
3. `ANTHROPIC_PROFILE` loads the named configuration file, `<config_dir>/configs/<name>.json`.
4. The Workload Identity Federation variables follow: `ANTHROPIC_FEDERATION_RULE_ID`, `ANTHROPIC_ORGANIZATION_ID`, and either `ANTHROPIC_IDENTITY_TOKEN_FILE` or `ANTHROPIC_IDENTITY_TOKEN`.
5. The active profile is last. It is resolved from `<config_dir>/active_config`, with a profile named `default` as the fallback.

One case stops the search early: a missing profile named in `ANTHROPIC_PROFILE` produces an error.